**Do I have to run `ant apply` once per file?**

*My project has grown to two agents, a skill, an environment, a memory store, and a deployment. Applying them one at a time is getting old.*

One command handles the whole directory. From the repository root, with `ant` CLI 1.30.0 or later, run:

```bash
ant apply .
```

The command creates the Claude API resources in dependency order, so you don't need to sequence them yourself. Once it finishes, `claude-lock.json`, the lockfile that records which resource each file created, holds an entry for every file in the project. Commit the updated lockfile so that later runs update those resources.